A manufacturing systems engineer watches Claude begin a defect investigation and wants to know how it locates his plant's configuration before reading any data.

The root-cause-capa skill in the Claude for Manufacturing plugin first finds the plant setup. From the task's own folder, and never by using `cd` to enter the plugin, Claude runs:

```
python3 -I <this skill's folder>/../../shared/scripts/plant_setup.py find
```

Claude then does the `setup_page_first` step, reads the profile at `profile_path`, and reads any rate at `rates_path`, following `../../shared/replies.md`.

Timing settings come from the `## Plant context` block, which supplies the source clocks, the shift boundary and the skew self-check. The skill tells Claude to read the clocks and measured skew from that block rather than assume them, because different systems record time differently: some in plant local, some in UTC and some with no zone.